A ceiling, in the openshell-policy quickstart from anthropics/claude-quickstarts, is the signed file that states the most network access any session of one kind of agent may hold in an NVIDIA OpenShell sandbox. The quickstart advises writing it the way the prover can compare it: exact binaries, exact hosts, `protocol: rest` with `enforcement: enforce`, and explicit methods and paths wherever the host serves more than you need.